During a Claude Code session, Claude can keep only so much in mind at once. Its working memory has a fixed ceiling, and the material it works with counts against that ceiling. This working memory is called context, and the limited space that holds it is the context window. Because the room eventually runs out, deciding what deserves a place in the context window is an important part of working well with Claude Code.